At a climbing gym, the front-desk agent asks the gym's own software whether a member's belay certification is current. The developer has been typing the answer back as if it were a chat message from the member, which leaves nothing connecting the answer to the lookup.

Claude Managed Agents, which is in beta, has a dedicated event for replying to a custom tool call: `user.custom_tool_result`. It travels in the `events` array of a SendEvents request:

```json
{
  "events": [
    {
      "type": "user.custom_tool_result",
      "custom_tool_use_id": "sevt_abc123",
      "content": [{ "type": "text", "text": "Certification valid" }],
      "is_error": false
    }
  ]
}
```

The link comes from `custom_tool_use_id`, which must hold the ID of the tool use being answered. The output goes in `content`, and `is_error` is `false` here because the lookup succeeded. The request needs the `managed-agents-2026-04-01` beta header.